**Q: When Claude for Manufacturing quotes a job, it builds a CAD model of the part. Is that something we'd send back to the customer?**

No. In the `rfq-to-quote` skill of the Claude for Manufacturing plugin (GitHub repository `anthropics/claude-plugins-official`), step 7 is the design step, and it builds an internal model of the customer's part for one purpose: so the plant can estimate how long the part takes to make. The skill calls the model an estimating aid. It is not the customer's design, it is never sent to the customer, and it never changes the customer's drawing. What step 7 hands forward is a draft geometry estimate for each line of the inquiry, which stays with the plant's estimator.